Silent model substitution means that a different model served a request than the one asked for, as with a provider fallback or a capacity reroute. It invalidates an eval comparison. A `/claude-api build-eval` runner guards against it by recording `model` from the response, not from config, and failing the attempt loudly on any mismatch beyond documented alias-to-snapshot resolution. Fallback may not appear in response fields at all, so the aggregate should be cross-checked against provider usage or billing records where those are exposed.